**`BetaAbstractMemoryTool` and its counterparts**

`BetaAbstractMemoryTool` is the class you subclass in the Python and C# SDKs to connect the Claude API memory tool to storage you choose. TypeScript offers `betaMemoryTool` for the same purpose, and in Java you implement `BetaMemoryToolHandler`. Across these four SDKs, the helpers take care of the tool interface and the tool-use loop, the cycle of Claude requesting an operation and your code answering. The backing store can be files on disk, a database, cloud storage or encrypted files. The helpers sit in each SDK's beta namespace.